**Permission approvals in Claude Code**

Permission approvals in Claude Code last for the current session by default, which is why the same commands trigger prompts again later. There are three ways to make an approval persist:

- Pick "always allow" at the permission prompt.
- Add the pattern to `permissions.allow` in `.claude/settings.json`.
- Run `/permissions` to manage approvals interactively.